**New to the Claude API: where can I learn how model names work?**

*I've been copying `claude-opus-5` into my requests without really understanding it. People also mention "aliases" and "pinned snapshots", and I can't tell how those relate to the string I'm using. What should I read?*

Read the Claude Platform page titled "Model IDs and versioning":

https://platform.claude.com/docs/en/about-claude/models/model-ids-and-versions

It explains all three things you named: how model IDs, aliases, and pinned snapshots work. The string you have been copying is a model ID, the identifier for Claude Opus 5 on the Claude API. IDs can differ by platform. The same model is `anthropic.claude-opus-5` on Amazon Bedrock and `global.anthropic.claude-opus-5` on Amazon Bedrock (bedrock-runtime).